# Decision guide: improving what users read from a Claude Fable 5 agent

Communication problems in long Claude Fable 5 runs call for either a tool or a prompt. The tool is `send_to_user`, an application-defined tool whose input message is displayed to the user mid-task. The prompt is a communication-style addendum, a block of instructions on how to write for the user.

| Situation | Choice |
|---|---|
| The user experience depends on content or direct interactions being delivered verbatim mid-task | Add `send_to_user` |
| The agent only narrates routine progress | The model's own summaries are typically adequate |
| The final message is hard to follow | Add the communication-style addendum |
| The text is narration or internal reasoning | Keep it out of `send_to_user` |

**Why the last row matters.** The tool is reserved for user-facing content. Calling it heavily for anything else defeats its purpose.

**Recognizing the readability problem.** After many tool calls and with a large working context, Claude Fable 5 can write dense arrow-chain shorthand, go deep into implementation detail, refer to thinking the user never saw, or phrase things too technically.

**What the addendum says.** Terse shorthand between tool calls is allowed. The final summary is held to a different standard, because its reader saw none of the work and needs to be re-grounded. The instructions ask for:

- the outcome first, then the one or two things needed from the user, each explained as if new, along with supporting detail;
- complete sentences with terms spelled out;
- no arrow chains, hyphen-stacked compounds or labels invented during the run;
- a separate plain-language clause for each file, commit, flag or other identifier;
- clear over short whenever the two conflict.